The `agent-proxy-key` Secret holds the key for Claude Code's self-hosted Agent Proxy in the example Kubernetes deployment, and it goes in the `agent-proxy` namespace. Until that Secret exists, the proxy's pod remains in the `ContainerCreating` state. Order matters here: restrict the pod's network access first, for example with a NetworkPolicy, and create the Secret afterward. Don't write the key with `kubectl apply`, which by default copies the value into an annotation, or with `--from-literal`, which puts it on the command line.